**When is `{ type: "disabled" }` a legal thinking value?**

*I'm writing client-side validation in TypeScript so that bad Claude API requests never leave our server. What are the rules for switching thinking off?*

Check the model first, then the effort level in `output_config.effort`.

For Claude Opus 5.6, Claude Sonnet 5.6 and Claude Opus 5.5, block `thinking: { type: "disabled" }` outright. Thinking is always on for those three, and the API answers with a 400 at every effort level.

For Claude Opus 5, let it through only when effort is `high` or lower, meaning `low`, `medium` or `high`. Combined with `xhigh` or `max`, it returns a 400. This pair is valid on Opus 5:

```typescript
thinking: { type: "disabled" },
output_config: { effort: "high" },
```